**Auto mode's messages for blocked calls in Claude Code**

Auto mode is a Claude Code mode that checks calls and can block them. Version 2.1.314 improved the messages shown for a blocked call, which now do three things. They name the command. They say that Claude may retry and that auto mode checks again. Finally, they point the user to `/permissions` as the place to review the call.